To pair Claude Opus 5.6 or Claude Mythos 5.2 with automatic summarizing (threshold compaction, beta, Messages API) on Bedrock, use the Bedrock entry with the longer list. It also takes Claude Opus 5.5, 5, 4.8, 4.7 and 4.6; Sonnet 5.6, 5.5, 5 and 4.6; Haiku 5.5; Fable 5.2, 5.1 and 5; and Mythos 5.1. One gap remains: Claude Mythos 5 is listed under Amazon Bedrock and left off here. The longer list is that of Amazon Bedrock (bedrock-runtime).